Four engineers at a language-flashcard startup experiment with a deck-building agent. Two launch runs in the browser and two from their laptops with their own keys. Their manager asks for a per-person token tally.

The usage report of the legacy Usage and Cost API can supply it for Claude Managed Agents (beta). Group the report by `account_id`, which holds the ID of the member who started the session. The field covers sessions started in the Claude Console and sessions started with a personal key scoped to a single workspace, so both habits are included as long as the laptop keys are of that kind.

Runs started with a workspace key or by a deployment won't be attributed to a person this way. Their `account_id` is `null`, and they are reported under `service_account_id`.